**`CLAUDE_DESKTOP_ADD_REPO=false` on Linux**

`CLAUDE_DESKTOP_ADD_REPO=false` is the line that helps keep a Linux device on the Claude Desktop versions that an organization distributes. The standard `claude-desktop` package otherwise adds Anthropic's apt repository. Before installing the package, put the line in `/etc/default/claude-desktop`, and create the file if it doesn't exist:

```
CLAUDE_DESKTOP_ADD_REPO=false
```

A device that already has the package needs one more step. Add the same line, then also delete `claude-desktop.list` and `claude-desktop-updates.sources` from `/etc/apt/sources.list.d/`, if those files exist.